Cost and token metrics from Claude Code can carry the real names of agents, skills, plugins and MCP servers. Someone who wants to see those names on the metrics gets them through an existing setting whose behavior was changed in Claude Code 2.1.273 to cover them as well. That setting is the environment variable `OTEL_LOG_TOOL_DETAILS`, given the value `1`.